The Global Admin told Dmitri over chat that she "thinks" she clicked through the approval for the Claude Office add-in before running off to a meeting. Dmitri, a systems administrator at a university finance office, wants proof before announcing the rollout.

The consent command of the claude-for-msft-365-install plugin includes a check for this. It looks for the add-in's service principal, the entry for the app in the tenant:

```bash
az ad sp show --id c2995f31-11e7-4882-b7a7-ef9def0a0266 --query appId -o tsv
```

Two outcomes are possible. If the command prints the same GUID, `c2995f31-11e7-4882-b7a7-ef9def0a0266`, the service principal exists in the tenant and admin consent worked. If it fails with an error saying "does not exist", consent didn't complete, and the Global Admin still has to open the consent URL and click Accept.